**Q: Two tutorials about Claude on Bedrock show different clients, and now I'm lost. Which Bedrock setup goes with model IDs that start with `anthropic.`, and what do I read before deploying?**

The tutorials can differ because Anthropic documents two separate Amazon Bedrock integrations. The one called Claude in Amazon Bedrock is documented with `anthropic.`-prefixed model IDs and uses the `AnthropicBedrockMantle` client. The other integration goes through `bedrock-runtime` and uses a different client, `AnthropicBedrock`.

For the `AnthropicBedrockMantle` route, read `https://platform.claude.com/docs/en/build-with-claude/claude-in-amazon-bedrock.md`. It shows the client for each SDK language and covers the auth paths, feature availability and regions. Before you deploy, check the features your app depends on and the region you plan to use against that page.